Niteshift, a cloud agent platform powered by Claude, claims that every change made on it is grounded in a fully verifiable system, so that teams can merge with confidence. A verified change, as Niteshift describes it, arrives with three things: a live preview, a video walkthrough and passing CI (continuous integration) checks. Niteshift presents these as the reason to trust what the agents changed.